Setup notes for an astronomy club's stargazing planner leave one blank to fill in: where Microsoft Foundry should host the model. The volunteer developer has picked Claude Opus 5.6 for planning observation nights and guesses that the Azure choice is the natural one.

Microsoft Foundry has two hosting options for Claude, Hosted on Anthropic and Hosted on Azure, but not every model comes with both. Claude Opus 5.6 on Foundry is Hosted on Anthropic only. The blank therefore has a single valid entry, and a Foundry deployment of Claude Opus 5.6 must be Hosted on Anthropic.

If the club insists on Hosted on Azure, the model has to change. Claude Sonnet 5.6 has both hosting options on Foundry, so it can be deployed either way.